The Sent connector for Claude, a connector for SMS, WhatsApp and RCS customer messaging, can check account details, balance, onboarding and KYC status. Its tools include `account.get`, `balance.get` and `onboarding.status`. A separate tool, `feedback.send`, sends feedback about the connector to the Sent team.